**Q: Since chat messages go through while calls are pending, can I drop my approve/deny UI and let people handle it in plain text?**

Keep the UI. In a Claude Managed Agents (beta) session with async tools, a `user.message` neither allows nor denies a call, whatever its text says. A call that waits for confirmation still needs your client to allow or deny it. A message also doesn't close a call or end a script, except after some stops. To end work, use the events made for it: a `user.custom_tool_result` with `is_error` set to `true` ends one custom tool call, and a `user.interrupt` ends every open script of the threads that it reaches.